**Q: I switched my sentiment classifier to `claude-haiku-5-5` but left the rest of the call as it was for Opus, with `max_tokens=16000`. Anything else worth changing?**

Two settings pair well with a simple, speed-critical Haiku call. A short label doesn't need a large output limit, so reduce `max_tokens`, for example to 1024. Then set effort to low through the `output_config` argument. In the Python SDK:

```python
simple_response = client.messages.create(
    model="claude-haiku-5-5",
    max_tokens=1024,
    output_config={"effort": "low"},
    messages=[{"role": "user", "content": "Classify this as positive or negative"}]
)
```

Note that `effort` sits inside `output_config`. If an answer runs past the smaller limit, the response has `stop_reason` `"max_tokens"`. Use this pattern only for simple tasks like classification, which is what `claude-haiku-5-5` is meant for.